**Q: How long is the report that the initiating-coverage skill is meant to produce, and what format does it come in?**

The success criteria in Task 5 (Report Assembly) of the initiating-coverage skill, in Anthropic's anthropics/financial-services GitHub repository, set the equity research initiation report at 30-50 pages, with 30 as the minimum, and 10,000-15,000 words, with 10,000 as the minimum. It should contain 25-35 embedded charts and 12-20 tables. The format is DOCX, a Word document, and not markdown; writing in markdown is listed as a pitfall, and no markdown syntax should be visible in the finished report.